**Q: Which Claude model does what in CodeRabbit's planner?**

CodeRabbit matches each Claude model tier to task complexity in order to optimize cost and latency. As described in Anthropic's May 27, 2026 article on the company, the split in its planning system has three levels. Opus drives the orchestration loop and does the higher-level strategic work of understanding the problem and setting overall direction. Sonnet takes that output and sequences it into structured planning steps. Haiku handles narrowly scoped operations such as context distillation and targeted tool use, where the question is specific enough for a smaller model to answer well.